**Am I right that RAINN's CTO treats platform privacy as a make-or-break step for nonprofits adopting AI?**

Yes. William Bondurant, CTO of RAINN (the Rape, Abuse & Incest National Network), offered two pieces of advice to nonprofit leaders considering AI for mission-critical work, and the second was to take your encryption and confidentiality requirements seriously when you pick platforms. He said the technology has to be aligned with the organization's mission. In RAINN's case, that meant choosing platforms "where the privacy story is end-to-end." He added a warning about the cost of neglecting this: "If you skip that step, the rest of what you build doesn't matter."